Going from triaging a fraction of alerts to having every alert investigated "with the same analytical rigor" is the change that one security CEO claims for his customers, whose investigation backlog, in his words, "disappeared" rather than shrinking. He also noted that his company protects itself with its own Claude-based platform. The speaker, quoted in an Anthropic case study, is Shachar Hirshberg, co-founder and CEO of Artemis.